Two marketplaces can each supply an installed Claude Code plugin with the same name, such as `formatter`. Asking for an update by that short name is then refused, and Claude Code prints the fully qualified commands, in `plugin-name@marketplace-name` form, for you to choose from. Without such a clash the short form is enough, because it is looked up among your installed plugins. This is how `claude plugin update` handles bare names, and a qualified call looks like this:

```bash
claude plugin update formatter@my-marketplace
```